**Which keys toggle the transcript and search history in Claude Code?**

Recalling previous commands the way bash and zsh do came to Claude Code on September 19, 2025, when version 1.0.117 added history search on Ctrl-R. That key combination had toggled the transcript until six days earlier. Version 1.0.113, dated September 13, 2025, moved transcript toggling off Ctrl+R and assigned it to Ctrl+O.